**Getting a token for the Federation Issuers endpoints**

Before calling anything under `/v1/organizations/federation_issuers` in the Claude API, a caller needs an OAuth access token scoped to `org:admin`, because these endpoints do not take Admin API keys. Two routes lead to such a token. It can come from a workload identity federation rule, with workload identity federation often shortened to WIF. It can also come from logging in on the command line with the scope named explicitly:

```
ant auth login --scope org:admin
```